# Code intelligence plugins in Claude Code

An editor with language support underlines a type error as soon as it appears and jumps to a function's definition on request. A code intelligence plugin brings those two abilities, live diagnostics and go-to-definition, to Claude in Claude Code.

With diagnostics, Claude notices a type error or a missing import that one of its own edits introduced, and it notices before you run your build. With navigation, Claude finds definitions and references by symbol. Without it, Claude falls back on text search.

The analysis comes from a language server, a separate program that Claude Code reaches through the Language Server Protocol (LSP). One plugin covers one language's server. The plugin supplies two pieces of information: the command that launches the server and the file extensions that the server handles. The server binary itself is a separate installation on your machine.

Those extensions also decide when the server begins running. Claude Code starts it the first time Claude edits a file whose extension belongs to the plugin. A freshly installed plugin therefore shows no diagnostics until Claude has edited a matching file.

Where the session runs matters. Code intelligence plugins work in terminal sessions. Claude Code doesn't start plugin language servers in cloud sessions, so Claude has neither diagnostics nor code navigation there.